An intern in his first week is asked to get a research chat demo running and would rather be guided than piece the steps together alone. The Chat SDK × Claude Managed Agents quickstart in the anthropics/claude-quickstarts repository has a guided route.

Two things must be in place first: Node 22.9 or later, and Anthropic auth. The auth can be an API key, or he can run `ant auth login` once. He then enters the quickstart's directory and asks Claude for the walkthrough:

```bash
cd managed-agents/chat-sdk
claude "walk me through setting up the Chat SDK and Claude Managed Agents"
```

Claude reads the quickstart's `skill.md`, the file that holds the setup walkthrough, gotchas and debugging notes, and drives the whole setup. Running the npm steps by hand remains an alternative.